**I assemble the `messages` array by hand, trim old turns, and strip empty thinking blocks. Is that safe on Claude Mythos 5.2?**

No. On the Messages API with Claude Mythos 5.2, return `thinking` blocks unchanged on every turn, empty ones included. Keep history append-only too: changing `system`, `tools`, or earlier messages and then sending thinking blocks back fails the prefix check, which is a 400 error. Test your code against `claude-mythos-5-2` by running a session with the `thinking-binding-controls-2026-08-01` beta header and `prefix_mismatch_behavior: "drop_block"`, logging `input_transformations`, and fixing each `prefix_binding_mismatch` entry. Append-only history also keeps the prompt cache warm.

While you're in that code, handle `stop_reason: "refusal"`, and read `stop_details.category` before you look at the response content.